Hana works at a surveying firm and has to call a vendor's native C++ library from a C# application. She wants to keep the vendor's types out of her managed headers, and she worries that an object the native code holds for callbacks could be cleaned up while still in use.

The video-sdk/windows skill in the partner-built Zoom plugin, written for the Zoom Video SDK for Windows, lists C++/CLI wrapper patterns that it says apply to any native library wrapped for .NET. Two address her concerns. `void*` pointers hide native types from managed headers. `gcroot<T^>` prevents the garbage collector, .NET's automatic memory manager, from collecting managed references held in native code, and the skill uses it for native-to-managed callbacks. Hana finds both in the skill's 8-pattern guide in `examples/dotnet-winforms/README.md`, where gcroot callbacks are Pattern 3.